**What a user sees after a leave is logged**

Once an employee's leave has been written to the leave register, the user of the employment-legal plugin gets a one-line confirmation from Claude. It names the employee or role, the leave type, the jurisdiction and the start date. It then gives the first deadline, saying both what it is and when it falls, and notes that the leave tracker will alert automatically. This confirmation is the sixth and final step of the log-leave skill in Anthropic's claude-for-legal GitHub repository.